**Q: We access Claude through a cloud provider, so I figured user profiles weren't an option. Am I wrong?**

User profiles work on AWS, Google Cloud and Microsoft Foundry. These are the opaque IDs a platform assigns to each end customer and sends with Claude requests so that Anthropic can tell customers' traffic apart. Setup and support aren't the same everywhere, though: they vary with the cloud platform and with the model you use. In certain cases you'll have to link your cloud account to your Claude organization. Check "Use user profiles on a cloud platform" for your platform and model before you create your first profile.